YUV420 video frames and PCM audio are the formats a program receives when it captures raw media from a Zoom Video SDK session on Linux. A program that needs to push its own audio or video into the session uses raw data injection instead, and one that needs to present content can share a screen or inject a custom share source. The Zoom plugin's `video-sdk/linux` skill, in Anthropic's knowledge-work-plugins repository, lists all of these as features of the Zoom Video SDK for Linux.